**Q: Am I right that I can't infer one thinking type from another in Claude's beta Models API? For example, `enabled` being false doesn't tell me anything definite about `disabled`?**

You're right. The `BetaThinkingTypes` object lists which `thinking.type` values a model accepts on requests, and Anthropic's reference says to read each key on its own. The example it gives matches yours: `enabled` can be false while `disabled` is true.

The object has entries for `adaptive`, `between_tools`, `disabled` and `enabled`, and each one holds its own `supported` boolean. To decide whether to send a given `thinking.type`, check the entry for that exact type instead of deriving the answer from one of the other keys.